Escalation efficiency is a task metric for a Claude customer support agent. It measures Claude's ability to recognize that a query needs human intervention and to escalate it appropriately. To track it, compare the percentage of conversations that were correctly escalated against the conversations that should have been escalated but were not. The benchmark is an escalation accuracy of 95 percent or higher.